Wedia, a company that provides digital asset management (DAM) solutions for organizing and searching visual content, integrated Claude into its platform to generate image metadata automatically. Afterward, Wedia's clients reported a 70% improvement in their ability to quickly find relevant images. The figure is the clients' own report, and it appears in Anthropic's case study of Wedia Group among the efficiency and quality results.